A language-learning app's team is writing a form validator for the field where admins type which repositories Claude in Slack may use. The same field feeds both a "can edit" box and a "can only read" box, and the team wants to know which spelling works in both.

Those boxes map to a Bundle's two lists in the Claude Tag API (beta, Claude Enterprise organizations only): the write access list, `repositories`, and the read-only list, `read_only_repositories`. The form `owner/repo` names one repository on github.com, and it's the only form that both lists take. Here `owner` is a GitHub organization.

```json
{
  "repositories": ["acme/lessons-api"],
  "read_only_repositories": ["acme/style-guide"]
}
```

The other forms, `owner/*`, `host/owner/repo`, and `host/owner/*`, belong in the write access list only, so the validator can accept just `owner/repo` for the read-only box.